**List and delete Claude Tag Slack channels**

*Need to enumerate Claude Tag Slack channels in Python and remove one. Methods and return types?*

The Anthropic Python SDK has a method for each in its beta organization namespace:

```python
page = client.beta.organization.claude_tag.slack_channels.list(**params)
removed = client.beta.organization.claude_tag.slack_channels.delete(id)
```

Enumerating uses `list`, which sends GET /v1/organizations/claude_tag/slack_channels and returns `SyncPageCursor[BetaClaudeTagSlackChannel]`. Removing uses `delete`, which takes only the `id`, sends DELETE /v1/organizations/claude_tag/slack_channels/{id} and returns `BetaClaudeTagDeletedSlackChannel`. Check the word order in that last type name if you write annotations: `Deleted` comes after `ClaudeTag`, unlike in `BetaDeletedClaudeCodeRBACGroupManagedSettings`, another type in the same SDK, where it follows `Beta` directly.